"Expect less thinking in long conversations" describes a tendency of adaptive thinking on the Claude API, the mode in which Claude decides for each request whether and how long to reason. The thinking per request tends to drop as the conversation grows. A hard turn that arrives late should therefore be steered from the prompt, for instance by ending that user message with `Please think hard before responding.` Steering a single turn this way leaves the cached prompt as it is.